**Q: We handle more than supplier bills: credit notes, delivery orders, customer refunds, the lot. Which kinds of draft can Claude file in Taokeh?**

The Taokeh connector, which links Claude to the Taokeh accounting software for Malaysian small businesses, has draft-creating tools for all three of those and more. They include:

```
create_asset_draft
create_asset_disposal_draft
create_bank_account_draft
create_bank_clearing_draft
create_bill_draft
create_contact_draft
create_contra_draft
create_credit_note_draft
create_customer_refund_draft
create_debit_note_draft
create_delivery_order_draft
create_delivery_order_invoice_draft
```

For your examples, the matching names are `create_credit_note_draft`, `create_delivery_order_draft` and `create_customer_refund_draft`. Every name here starts with `create_` and ends in `_draft`. Claude files drafts that a person approves in Taokeh, and the connector has no tool that posts to the ledger.